False fails are the cheaper of the two errors in the model × effort cost walk, which searches Claude model tiers and effort levels with an eval. A cell, one tier at one effort, is wrongly scored under the quality floor, and the consequence is only that the walk moves one cell right, to higher effort. A dedicated rule covers the case: any fail inside the noise bar of the floor, the spread seen across baseline repeats, is re-tested before the walk steps right on its account.